About 27% of AI-assisted work was work that would not have happened without the AI's help. Tasks in this category included exploratory work too costly to justify by hand, nice-to-have tools such as interactive dashboards, and scaling projects. The number comes from internal research at Anthropic and is reported in Anthropic's 2026 Agentic Coding Trends Report, where it accompanies the point about productivity through output volume.